# Design note: what session hooks can and can't observe in Claude Desktop on 3P

**Goal.** Run two hooks for every user: a `SessionStart` hook that logs new sessions and a `UserPromptSubmit` hook that blocks certain prompts. Hooks run at set points in a session, and Claude Desktop on 3P lets an administrator run them for all users and also turn off those that users add.

**Blocking has a gap on the first message.** When `UserPromptSubmit` blocks a prompt, that turn stops and the user sees the hook's reason. To generate the session's title, however, Claude Desktop sends each session's first message in a separate request. That request has no tools and doesn't pass through hooks, so a blocked first message still reaches the organization's inference provider. The design therefore treats the hook as stopping the turn, not as keeping first messages off the provider.

**A session start doesn't imply a message.** A new session can start early, while the user is typing the first message. `SessionStart` hooks and MCP servers then run even if the message is abandoned. Claude begins no turn until the user sends it. No configuration key disables early start, so the log can contain sessions with no prompt.

**Where early start applies to tasks and local Code sessions:**

- Tasks: Claude Desktop 19.56994.0 or later.
- Code sessions: Claude Desktop 19.28495.1 or later, in a folder on the device that the user already trusts.
- Exceptions: a Code session with the worktree option on, or one run through a corporate launcher, still starts at the first message.

**Decision.** Count activity from submitted prompts rather than from `SessionStart` entries.